**This appeared in my event stream. What is it telling me, and what do I copy from it?**

*Day two with Claude Managed Agents:*

```json
{
  "type": "agent.tool_use",
  "id": "sevt_01def...",
  "name": "bash",
  "input": {"command": "pip install -r requirements.txt"},
  "evaluated_permission": "ask",
  "evaluation": {"type": "always_ask"},
  "processed_at": "2026-03-25T14:01:45Z"
}
```

Your agent wants to run a shell command and is waiting for permission. `name` and `input` show the `bash` tool and the exact command. `evaluated_permission` is the outcome of the permission check, and `"ask"` means the call is paused. `evaluation.type` names the policy responsible, here `always_ask`, under which each call waits for approval.

Copy the `id`. Send a `user.tool_confirmation` event with that value as `tool_use_id` and `result` set to `"allow"` or `"deny"`. Claude Managed Agents is in beta.